**I'm reviewing a fresh install of self-hosted Claude Managed Agents. Does any code that an agent writes run on the server itself, or only on workers?**

Some can run on the server. Dynamic workflows, a beta feature, run agents' scripts inside your self-hosted Claude Managed Agents server, and the feature is on by default. A fresh install therefore has it active without anyone having enabled it.

That default is the opposite of features such as MCP servers, Git repositories, web tools and the Files API, which are off after installation until you set them up. As the operator, make an explicit decision about whether to keep dynamic workflows on, and put that decision in your review.